An e-learning company's grading pipeline ends every large job by asking the agent to print its plan, just so that the status email can say how the job went. That step adds a paid turn to each session.

The step can be dropped. In Claude Managed Agents (beta), reading the dynamic workflow, the plan that the agent wrote for a run, is not needed to follow the run or to report its result or cost. Events already mark the run's start and end, as in this Python SDK loop:

```python
with client.beta.sessions.events.stream(session.id) as stream:
    for event in stream:
        if event.type == "workflow_run.created":
            print("started", event.workflow_run_id)
        elif event.type == "workflow_run.status_ended":
            print("ended", event.workflow_run_id, event.result.type)
```

The paid request is better kept for occasions such as improving a past run's quality, cost or speed.